Workload Identity Federation's URL constraints govern the issuer and JWKS URLs that Anthropic fetches while verifying JWTs for Claude API access. Such a URL must use `https` on port 443 with a public DNS hostname that resolves to public IP addresses, and IP literals are not accepted. URLs that Anthropic does not fetch are exempt. When the JWKS source is `explicit_url` or `inline`, `issuer_url` is compared as a string, so it may reference an internal hostname.